Order matters when the key version behind your Google Cloud Storage bucket is disabled and also scheduled for destruction: `restore` comes first, and enabling comes second. A version that is only disabled needs just the enabling step. In the Enterprise Frontier Safeguards (EFS) beta, you can repair customer-owned storage yourself for this cause, for changed grants or settings, and for a deleted custom role, while your Anthropic account team handles everything else. The enabling command is:

```bash
gcloud kms keys versions enable
```